Inside its Kubernetes container, a zoo's exhibit-sign writer sees no trace of the identity agent that runs on the node. The code is ready to request its own token for the Claude API but has nothing to connect to.

The application container needs a mount and an environment variable. With Idira Secure Workload Access (SWA), a token provider is a function that fetches the JWT-SVID (a short-lived JWT carrying the SPIFFE ID) from the SWA Agent. The Anthropic SDK exchanges it through Workload Identity Federation.

Add a `hostPath` volume that mounts `/tmp/swa-agent/public` at the same path in the application container. Then point the SPIFFE client library at the socket:

```bash
export SPIFFE_ENDPOINT_SOCKET="unix:///tmp/swa-agent/public/api.sock"
```

This path applies to Kubernetes; VMs and bare metal use another. Restrict which processes can reach the socket, because any process that can fetch the JWT-SVID can act as the workload on the Claude API.